**Q: I've worked with the S&P Global funding tools for a while, and my read is that the funding-digest skill trusts the rounds tool more than the summary tool. Do I have that right?**

Yes. The funding-digest skill, part of the partner-built S&P Global plugin in the anthropics/financial-services repository, describes `get_funding_summary_from_identifiers` as the less reliable of the two. If that summary tool errors or returns zeros, Claude should fall back to `get_rounds_of_funding_from_identifiers`, the rounds tool. The skill goes further with a standing rule for the deal flow digest: "Never rely on the summary tool as the sole data source."